# Troubleshooting Claude Duet (research preview)

Claude Duet is a proactive agent that works in the apps you connect to your Claude account and messages you when something needs you. These entries cover problems you may meet during the research preview.

## An urgent email arrived and Claude Duet said nothing

**Cause:** Claude Duet checks your accounts at set intervals. An urgent item can land after one check and before the next, and Claude Duet can miss it.

**What to do:** Open the account directly when you are expecting something that can't wait.

## A task was closed before it was finished

**Cause:** Claude Duet can close a task for you when it can see that the task is over, and it may close one too soon.

**What to do:** Reopen the task. The Tasks tab, at the bottom of the phone app, is where you see what Claude Duet is working on, and it highlights the tasks that need your input.

## A project or a connected app seems out of reach

**Cause:** Claude Duet can't see all of your projects yet. Some connectors, which link Claude to your apps, work with limits in Claude Duet, and others aren't available there yet.

**What to do:** Look up the connector in the help center's list of limitations, which says which ones are affected.

## You want Anthropic's team to know about a problem

**What to do:** Report it from the chat. Tell Claude Duet in plain words what happened, and it passes your report to the team. Feedback travels the same way. For example: "You closed my invoice task before the reminder was drafted. Please report this as an issue."